**Stocking a jump host before upgrade night**

*Question:* I'll run our self-hosted Claude Managed Agents upgrade from a fresh admin host. We deploy on Kubernetes. Besides the release archive, which tools do I install, and do versions matter?

*Answer:* Install two, and check both versions. The first is `age`, an encryption tool (https://age-encryption.org) that the backup commands use; it must be version 1.4.0 or later. The second is `pg_dump`, which Kubernetes deployments need. Its major version has to equal your database server's major version, which is 16 or later, because a mismatch can make a restore fail. Confirm from that host that `pg_dump` can actually connect to the database. A Docker Compose deployment still needs `age` on the upgrade machine, but the `pg_dump` requirement is for Kubernetes.